**How to write a current date/time tool function for Claude in Python**

A tool function is a Python function that Claude can call for information it needs. These steps build the date/time tool from the Claude Academy course on Claude with Google Cloud's Vertex AI.

**Step 1: Define the function.** Give it one parameter, `date_format`, which controls how the date appears.

```python
from datetime import datetime

def get_current_datetime(date_format="%Y-%m-%d %H:%M:%S"):
    if not date_format:
        raise ValueError("date_format cannot be empty")
    return datetime.now().strftime(date_format)
```

**Step 2: Keep the guard clause.** The line `if not date_format:` stops the function from formatting a date with an empty string. The course notes that Claude rarely makes this mistake. The check is still worth having, because the message "date_format cannot be empty" helps Claude understand what went wrong and how to fix it.

**Step 3: Try several formats.** With no argument, the default `"%Y-%m-%d %H:%M:%S"` yields output like "2024-03-15 14:30:45". Other format strings change the result:

```python
get_current_datetime("%H:%M")      # Returns "14:30"
get_current_datetime("%B %d, %Y")  # Returns "March 15, 2024"
```

The values in the comments show the shape of each output. The actual values depend on when the function runs.

**Step 4: Describe the function to Claude.** Create a JSON schema for `get_current_datetime`, so that Claude has a description of it.

**Step 5: Integrate it into your chat system.** Expect the harder work in these last two steps. The Python above is simple, while properly connecting it to Claude's tool-calling system is where the complexity comes in.